**Our OAuth library already has error responses built in. Can I reuse them when I turn down a Claude Managed Agents workload grant, or do I write new ones?**

Reuse them. A workload authorization grant is the short-lived JWT that Anthropic posts to your token endpoint on behalf of an agent, and the feature is in beta and available by request. If any check on the grant fails, whether that's the issuer, signature, audience, time window, scope or replay check, your authorization server answers with a standard OAuth error such as `invalid_grant` or `invalid_scope`. No custom error format is needed. Issue an access token only when every check passes.